**Briefing: two headline numbers and the vision in the Coinbase case study**

**Company profile.** Anthropic's case study classifies Coinbase, the cryptocurrency exchange, under financial services. It gives the company size as medium, the location as North America, the product as the Claude Platform, and the partner as Google.

**First number: 99.9999%.** This figure concerns availability for customer fund access, and it is stated as a commitment. Varsha Mahadevan, Senior Engineering Manager at Coinbase, explained: "In our industry, it's essential that customers have uninterrupted access to their funds. We're committed to achieving 99.9999% availability for near-constant uptime and reliability."

**Second number: 35-50 apps.** This is the count of applications built with CB-GPT, short for Coinbase GPT. Coinbase created CB-GPT as an internal platform for building AI-powered applications, intended for rapid experimentation and development. Teams use it to prototype new AI use cases quickly and launch them. Mahadevan's own phrasing of the total was "over 35 to 50 applications."

**How CB-GPT relates to the company's aims.** The case study says the platform supports Coinbase's vision of providing AI assistance for all employees and customers. Mahadevan described that vision as two-fold, with AI support for every customer and for every employee. On the employee side, Mahadevan said that "AI frees up hours each week for employees across various roles," and added that the point is exploring new frontiers and not only doing more of the same work.

**Stated ambition.** Mahadevan said, "We think Claude will help Coinbase build solutions for different customer segments and bring a billion customers to the crypto economy." The billion is Coinbase's expectation for the future, as distinct from a result already reached.